**I've been treating `toolset_name` as response-only metadata and dropping it from my results. Fine, right?**

Keep it. With Claude's browser use tool (`browser_toolset_20260801`), the field travels in both directions. Claude puts `"toolset_name": "browser"` on every member `tool_use` block, and your application echoes it on each matching `tool_result`. The specific operation is identified separately, by `name` on the `tool_use` block.

Claude's call:

```json
{
  "type": "tool_use",
  "id": "toolu_01UvHU5cDyTZ2vXKf5wCkPqR",
  "name": "read_page",
  "toolset_name": "browser",
  "input": { "filter": "interactive" }
}
```

Your result:

```json
{
  "type": "tool_result",
  "tool_use_id": "toolu_01UvHU5cDyTZ2vXKf5wCkPqR",
  "toolset_name": "browser",
  "content": [
    { "type": "text", "text": "link \"Pricing\" [ref_5]" }
  ]
}
```

Here `name` says which member tool to run, `read_page`, and `toolset_name` says that the call belongs to the browser toolset.